**Q: When the pre-built summary gets swapped into the chat, what happens to the latest messages that it doesn't cover yet? Are they lost?**

They are kept. In the Claude Cookbook's instant compaction recipe (Python Anthropic SDK, class `InstantCompactingChatSession`), `compact()` rebuilds the conversation as one user message carrying the summary, called the session memory, followed by every message not yet summarized:

```python
with self._lock:
    unsummarized = self.messages[self.last_summarized_index :]
    summary_message = [
        {
            "role": "user",
            "content": f"""This session is being continued from a previous conversation. Here is the session memory: {self.session_memory}.Continue from where we left off.""",
        }
    ]
    self.messages = summary_message + unsummarized
    self.last_summarized_index = 1
```

`last_summarized_index` marks where the unsummarized messages begin. It resets to 1, the position right after the summary message. The whole swap runs under the same `threading.Lock` that background updates use.